The purpose of `span.outcome_evaluation_ongoing` is to show that the grader is still at work. In Claude Managed Agents (beta), the grader is the separate evaluator that scores an outcome's artifact against the developer's rubric, and this event is its heartbeat. The payload carries `outcome_id`. It does not expose the grader's thinking: that reasoning is opaque, so a client can tell that evaluation is running but cannot see what the grader is considering.